**Q: Transcript options in VideoDB? I need speakers marked on one file and SRT for another.**

Both are options of the `/transcript` command in the VideoDB plugin for Claude, which gets the transcript of a video or audio file. The usage is:

```
/videodb:transcript <YouTube link, URL or m- id> [timestamps | speakers | srt | vtt | "translate to Spanish"]
```

The file is given first, as a YouTube link, a URL or an `m-` id. The bracketed part lists five options: `timestamps`, `speakers`, `srt`, `vtt` and "translate to Spanish". For your two files, run the command with `speakers` on the first and with `srt` on the second.